For a month of tight spending, an engineering manager made his team request Claude Code's faster, pricier-per-token replies anew in every session. The squeeze is over, and he worries that each developer will have to redo their old preference by hand. They won't. He had set `fastModePerSessionOptIn` to `true`, which makes Claude Code stop honoring a saved `fastMode: true` at session start but leaves that key in each person's user settings file. Turning the opt-in off brings the earlier behavior back:

```json
{
  "fastModePerSessionOptIn": false
}
```

New sessions on a supported model then start with fast mode on for anyone who has `fastMode: true` saved. On Fable 5.2, that applies only to people who turned fast mode on while using Fable 5.2.